# Troubleshooting: a storage problem with no webhook event

**Applies to:** organization webhooks (beta) on the Claude API, for buckets used as customer-owned storage.

**Symptom:** You suspect trouble with a bucket, yet your endpoint received neither `external_storage.failed` nor `external_storage.recovered`. These events report the outcome of Anthropic's daily bucket check.

Begin by reading the bucket's `status` through the Admin API, then match what you see to a cause below. `status.healthy` is the last recorded verdict, and `status.last_checked_at` is its time.

**`status.last_checked_at` has stopped advancing.** The check isn't reaching a result. `status.healthy` stays as it was, and both events may be missing until a check produces a verdict. An IAM role that someone removed or edited is a possible cause, so inspect the roles that grant Anthropic access.

**Transcript and Safety Case objects are no longer appearing.** The IAM roles for Transcripts and Safety Cases may be the only part failing. The daily check can pass in that state, so `status.healthy` might not move and neither event is assured. You detect this by looking for those objects yourself.

**`status.healthy` is `false`, and no email came either.** Buckets at several organizations, including yours, may have begun failing on the same day. Both events and the notification emails can be missed then, and the field usually shows `false`.

**No events of any type are arriving.** Your default workspace's encryption key may have failed. If it encrypts the endpoint's name, description, or signing secret, you can miss every event until the key works again. `status.healthy` remains current in this case.

**Prevention:** Add two signals alongside the webhooks. Confirm that objects land in the bucket while you send requests, and catch up on missed events at a regular interval.